A caller that moderates comments with Claude in Python can unpack a violation flag, a list of violated categories and an explanation from one function call. For a comment with no violation, the list is empty and the explanation is `None`. For a flagged one, the values come from `assessment.get("categories", [])` and `assessment.get("explanation")`, where `assessment` is the parsed JSON reply and `assessment["violation"]` is the flag.

```python
violation, violated_categories, explanation = moderate_message(
    comment, unsafe_categories
)

if violation:
    print(f"Violated Categories: {', '.join(violated_categories)}")
    print(f"Explanation: {explanation}")
else:
    print("No issues detected.")
```

Anthropic's Claude API example with this behavior is `moderate_message`.